**Troubleshooting: an MCP task does not move after `tasks/update`**

This entry applies to the Tasks Extension of the Model Context Protocol (MCP) as described in SEP-2663 (created 2026-04-27, Final). That proposal preserves the accepted design; the current MCP specification is authoritative. A task is an asynchronous handle returned for `tools/call`, and `tasks/update` delivers the client's `inputResponses` to the server's `inputRequests`.

**The update was acknowledged, but `tasks/get` still shows `input_required`.** This is permitted. A successful update MUST be acknowledged with an empty result, and that acknowledgement is eventually consistent. The server MAY accept the responses and reply before `tasks/get` or `notifications/tasks` reflects them. The client SHOULD go on polling or receiving notifications until the task reaches a terminal state.

**The status still has not changed much later.** Look at `ttlMs`, the task's time to live in milliseconds. When it is non-null, the client MAY use it as a backstop. Once `createdAt` plus `ttlMs` has passed without the observable status reflecting the update, the client MAY regard the task as no longer usable. Recompute the deadline from the latest response, because `ttlMs` MAY change during the task's life.

**The task turned to `failed` or vanished.** After the TTL elapses, a server MAY mark the task `failed` at any point, and it MAY delete the task at any time afterward.

**`tasks/update` returned a JSON-RPC error.** Servers SHOULD respond this way when the `taskId` does not correspond to a known task. Compare the identifier with the one returned at creation, and check whether the TTL has already passed, since the server may have deleted the task.